To link a cloud account when you enter the Claude Console by way of Google Cloud or AWS, start inside the Console. Other users sign in to Anthropic's Verification Portal at https://portal.anthropic.com, but your route runs through the Grants or Programs page, found at https://platform.claude.com/settings/grants. The button to click on that page is labeled **Open Verification Portal**.